**`/legal-response`: details for a vendor question**

In Anthropic's Legal Productivity Plugin, the `/legal-response` skill handles legal questions from vendors under the inquiry type `vendor` or `vendor-question`. Step 4 instructs Claude to prompt the user for four details: the vendor name, the reference agreement (if applicable), the specific question being addressed, and the relevant contract provisions. These details are then used in Step 5 to populate the template.

```
/legal-response vendor
```